Rosa's product depends on a mature Model Context Protocol (MCP) add-on, and she hears that its maintainers want to retire it. She checks the repository, sees the specification in its usual place, and assumes the rumor is false.

The location alone cannot settle that. Under SEP-3392 (Extension Lifecycle, created 2026-09-25), a deprecated Stable extension stays under `specification/stable/` while deprecated and moves to `specification/archived/` only when it is removed.

Rosa should look for a deprecation SEP instead. A Stable extension is deprecated by an Extensions Track SEP, and that deprecation carries the requirements, minimum window and Tier 1 SDK obligations that SEP-2596 sets for a core feature. The withdrawal option that an Extension Maintainer has applies to Experimental and Beta extensions, so a Stable one ends through this deprecation process.